`Timeout`, left unset on an `AnthropicClient`, doesn't come down to one fixed number in the Anthropic C# SDK. For a non-streaming Claude API request, the default is 10 minutes. A request whose `MaxTokens` is below 20,000 gets a shorter default, which can be as low as 30 seconds. Giving `Timeout` a `TimeSpan` when the client is constructed overrides the default for the whole client:

```csharp
using System;
using Anthropic;

AnthropicClient client = new() { Timeout = TimeSpan.FromSeconds(42) };
```